The Claude Enterprise per-seat activation credits promotion, which gave eligible new Claude Code and Claude Cowork users on usage-based Claude Enterprise plans $1,000 in usage credits each, had a fixed window and a cap. Anthropic set it to run from June 2 to July 2, 2026. It covered up to 10,000 seats per organization, and the announcement stated that terms apply.